Five configurations of Claude Opus 5.5 on the Claude API made up Anthropic's elapsed-time experiments, which tested a time-matters sentence plus a clock of elapsed seconds:

- Single agent, `medium` effort (the model's default)
- Single agent, `low` effort
- Single agent, `medium`, with sentence and clock
- Team, `medium`, without them
- Team, `medium`, with them

Every one ran with default adaptive thinking, the production safety classifiers enabled, streaming, and `max_tokens` at 128,000.